**We keep our fallback model list in one PHP config value. Do the server-side option and the SDK middleware need different formats?**

One format serves both. In the Anthropic PHP SDK, refusal fallbacks name the model to use after a Claude request is refused, and that is written as a list of arrays, each with a `'model'` key. The beta server-side `fallbacks` argument takes that shape, and so does the constructor of `RefusalFallbackMiddleware` (`Anthropic\Lib\Middleware`), the client-side option for providers without server-side support:

```php
$fallbacks = [['model' => 'claude-opus-4-8']]; // fallback for claude-fable-5-2
$middleware = new RefusalFallbackMiddleware($fallbacks);
```

The value inside can still differ, because the middleware needs that provider's model ID. Neither `MantleClient` nor `Foundry\Client` can use the middleware; write the retry there.